**Declaring a server where only some tools need sign-in**

Some MCP servers start with no sign-in and demand it for just part of their tools. An author submitting such a server to the Claude Connectors Directory opens the developer portal's Authentication step and finds the **How users authenticate** section, where **Authentication methods** sets how users sign in and **Authentication requirement** sets whether they must. The choice that fits this server is **Required when the server asks**.